Measuring impact in the scaling stage of a Claude Cowork rollout shifts emphasis among three questions defined earlier in the deployment: are people using it, how deeply, and is it paying off? The third question now takes priority, with a focus on outcomes that matter to leadership. Administrators should pair quantitative data with qualitative examples, such as short case studies from team leads, and set a regular reporting cadence, for example quarterly business reviews, to keep stakeholders informed.